Hoping to maintain a single file, an administrator named Owen points two Claude Code variables at the same script. It already starts Claude Code's background sessions correctly, but it fails once it also sits in front of the shell commands Claude runs.

The two variables hand over the command in different shapes, so Owen needs two scripts. `CLAUDE_CODE_PROCESS_WRAPPER`, which wraps Claude Code's own processes, gives its launcher separate argv tokens, and the launcher ends with `exec "$@"`. `CLAUDE_CODE_SHELL_PREFIX`, which wraps shell commands such as Bash tool calls, hooks and stdio MCP server start commands, gives its wrapper one shell-quoted string in `$1` to re-evaluate.

A launcher written for the first variable doesn't work as a wrapper for the second, and the reverse fails too. `CLAUDE_CODE_PROCESS_WRAPPER` needs Claude Code v2.1.208 or later and is ignored on Windows.